**Claude Tag Activity Feed events for plugin changes**

A Claude Tag Activity Feed event is recorded when a Claude Tag Bundle's plugins change. A Bundle gives Claude tools in the Slack channels and workspaces it's attached to, and its plugins add components such as skills, hooks and MCP servers to Claude's sessions. The specific event for a plugin change can be looked up in the Claude Tag Activity Feed events reference. Plugin lists are managed with the Claude Tag API, which is in beta and restricted to Claude Enterprise organizations.